Claude Platform's full price list, on the Pricing page at https://platform.claude.com/docs/en/about-claude/pricing, includes batch discounts and prompt caching rates for Claude models. Batch API requests are 50% off. Prompt caching reads are priced as a share of the base input price, and that share varies by model: it is 2.5% on Claude Fable 5.1 and 5% on Claude Opus 5.6, for example, against a general rate of 10%.